**Is Claude Code basically just a code generator I call when I need a function written?**

*I've been treating it as fancy autocomplete. Am I missing something?*

You are using a small part of it. Claude Code is designed as a collaborative partner that works alongside you through every phase of a software project, from the initial setup through deployment and support. A useful mental model is another engineer on your team rather than a tool that emits snippets. In practice that means you can have it study your codebase, plan a feature with you, implement it, write and run tests, and handle git commits. Writing code is one of its jobs, but the design covers the whole life of the project.